For a conference planning tool, one agent delegates venue, catering and speaker research to other agents. The developer expected to open a connection per helper just to show who is busy.

In a multiagent session of Claude Managed Agents (beta), the primary thread's stream already shows child-thread activity, because child-thread transitions are cross-posted to it. A `session.thread_status_running` event for the venue agent's thread therefore appears on the primary stream.

Two message events on that stream show the handoffs. `agent.thread_message_sent` means the agent that the session runs sent a task or follow-up message to another agent, such as "find venues for 300 people". `agent.thread_message_received` means an agent sent a report or question to the session's agent. Both names are written from the viewpoint of the thread whose stream carries the event.